**I've followed how Rakuten deploys agents across engineering, sales and finance, but what is all of it ultimately for? Has the company named a goal?**

It has. When Anthropic asked about the end state in a Q&A on Claude Managed Agents, Yusuke Kaji, Rakuten's General Manager of AI for Business, answered: "Our end state is simple: Rakuten becomes an entity that lowers the cost of innovation so we can accelerate our contribution to society." The statement has two parts. Lowering the cost of innovation is what Rakuten intends to do with AI agents, and a faster contribution to society is the purpose he gives for it. Kaji described this as the destination Rakuten is building toward, so it is an aim and not a result the company reports having reached.